**Where did the look-and-feel options go in the Claude app?**

*I want to tweak how Claude looks, mostly colors and typefaces, but I can't find the menu. Where do those live?*

Those options are grouped under Settings > Appearance in the Claude app. That page holds Theme, which controls light and dark mode, along with Interface font and Response font. To get there, log in and click your initials or name in the lower left corner, then open Settings and go to Appearance. If your account shows the older Settings layout, look under Settings > General, because that is where the theme and font controls sit in that layout.